**Q: An outside system needs to send data through our Celigo integration and query it synchronously. Which part of the Celigo plugin for Claude handles that?**

That is the job of the `building-apis` skill in the Celigo plugin, which is listed in the Claude marketplace. The skill is for building Celigo APIs. A Celigo API is a custom HTTP endpoint that lets external systems push or query data synchronously through Celigo integrations, so it fits both the sending and the querying in your case. The listing says to use `building-apis` when creating APIs and when proxying authenticated requests, among other tasks.